Whoever is on call for a live agent should be able to roll it back without convening a meeting, which requires a rollback trigger defined with enough specificity to act on. Cases that are already in flight need a plan as well, as part of a cutover worked out ahead of go-live. Anthropic's forward deployed engineers recommend both measures in the rollout step of the agent playbook described in "How Anthropic's engineers turn ideas into AI agents," published December 7, 2026.